**Q: A couple of low-quality sites keep turning up in our agents' research. Can I ban just those for the whole self-hosted Claude Managed Agents server?**

List them in `web_tools.blocked_domains` and apply the change. The setting blocks the listed domains for every agent on the server.

Check first whether the server already uses `web_tools.allowed_domains`, because the two settings can't be combined. You pick either an allowlist or a blocklist. Keep in mind as well that a blocklist, like any domain list, doesn't limit search queries: each one still goes to the search service. Finally, update any existing agent that conflicts with the new limit before you start sessions with it.